**Comparison: krea-marketing and krea-motion**

The Krea plugin, found in the Claude marketplace at claude.com/marketplace/plugins/krea, offers Krea AI skills for generation workflows, marketing creative, product motion, and packaging design. Two of its skills, krea-marketing and krea-motion, both deal with brand and marketing work, and their descriptions separate them by the kind of output.

| | krea-marketing | krea-motion |
|---|---|---|
| Stated purpose | Marketing and paid-social creative | Product, brand, and marketing motion |
| Named work | Packaging design and mockups, product photoshoots, marketplace cards, static, UGC and video ads, campaign key visuals, ad storyboards, product launches | Animating a product still, render, logo, or mark; reveal films; web and PDP loops |

UGC stands for user-generated content, and PDP stands for product detail page.

Packaging design, one of the four areas in the plugin's summary, appears in the description of krea-marketing. Product motion, another of the four, is the territory of krea-motion, which takes something like a product still or a logo and animates it. Video belongs to both skills in different forms: krea-marketing lists video ads and ad storyboards, while krea-motion lists reveal films and loops.

The description of krea-motion also carries an exclusion. It says the skill is not for anime, character, or narrative animation, and it points to another skill in the plugin, krea-generate, instead.